**Q: I use automatic compaction in the beta Messages API. Can I steer what the summary covers, and can I see the result before things carry on?**

Both are possible. The `compact_20260112` edit in `context_management.edits`, which compacts older context automatically at a trigger threshold, has two optional fields for this. `instructions` is a string with additional instructions for summarization. `pause_after_compaction` is a boolean that sets whether to pause after compaction and return the compaction block to the user.

```json
{
  "context_management": {
    "edits": [
      {
        "type": "compact_20260112",
        "instructions": "Keep every file path and open task.",
        "pause_after_compaction": true
      }
    ]
  }
}
```

Send this in the body of `POST /v1/messages` on the beta Claude Messages API.